**Q: Our config never mentions Sonnet 4.5, but we run an older Claude Code on Google Cloud's Agent Platform and Microsoft Foundry. Are we clear of the retirement?**

Not if your version is earlier than v2.1.332. Before that release, the `sonnet` alias resolves to Sonnet 4.5 on Agent Platform and Microsoft Foundry, and so does the default model on Foundry. Sonnet 4.5 has retired on both platforms, so requests to it fail.

Point the alias at a newer model. On Foundry, use the newer model's deployment name as the value.

```bash
export ANTHROPIC_DEFAULT_SONNET_MODEL='claude-sonnet-5'
export ANTHROPIC_DEFAULT_OPUS_MODEL='claude-opus-4-8'
```

Set the Opus variable too, as the second line does. Without `ANTHROPIC_DEFAULT_OPUS_MODEL`, the default model on Agent Platform can become the Sonnet model you set.